A behavioral proxy is an eval metric that scores a behavior standing in for the real outcome. The `/claude-api hillclimb` flow, which improves a Claude-powered app over repeated eval rounds, allows for a proxy when the real outcome is too expensive to measure every round. Two obligations come with it. The substitution is stated up front, before the loop starts, and the winning version of the app is run on the real eval once at the end.